**OK, my vector search returns the right chunk. How do I actually give it to Claude?**

Combine it with the user's question in one prompt, which is the final step of a retrieval-augmented generation (RAG) pipeline. One layout opens with an instruction, puts the question in `<user_question>` tags, and puts the most relevant text chunk in `<report>` tags:

```
Answer the user's question about the financial document.

<user_question>
How many bugs did engineers fix this year?
</user_question>

<report>
## Section 2: Software Engineering
This division dedicated significant effort to studying various infection vectors in our distributed systems
</report>
```

Claude receives the question and the retrieved context together, which lets it answer from your document rather than only from its general training knowledge.